**Adding a second EKS cluster to Claude API federation**

Bringing another EKS cluster into Workload Identity Federation means registering another federation issuer, because issuers are registered one per cluster. Take the `iss` claim that the new cluster's tokens carry and copy it without changes into `issuer_url`; an exact match is required. The cluster's issuer publishes a public JWKS endpoint, which is why the right setting is discovery mode:

```json
{
  "name": "prod-eks-uswest2",
  "issuer_url": "https://oidc.eks.us-west-2.amazonaws.com/id/...",
  "jwks": { "type": "discovery" }
}
```